Priyanka coordinates volunteers at a nonprofit. The joining link for the group's Claude organization is pasted in her welcome email, and this week's volunteers say it doesn't work. She asks the technical volunteer what happened to it.

He looks in Claude's Compliance API activity feed, GET `/v1/compliance/activities`, which records organization invite link changes under three activity types. `org_invite_link_generated` means a link was generated. `org_invite_link_disabled` means the link was disabled. `org_invite_link_regenerated` means the link was regenerated, which invalidates the previous link. One request covers all three:

```
GET /v1/compliance/activities?activity_types[]=org_invite_link_generated&activity_types[]=org_invite_link_disabled&activity_types[]=org_invite_link_regenerated
```

He finds an `org_invite_link_regenerated` record from Tuesday, with an `actor` and a `created_at` value. The link in Priyanka's email is the invalidated one, so she swaps in the current link.